# Decision guide: thinking off or low effort on Claude Platform?

Two controls make Claude respond faster. One turns off thinking, the reasoning that precedes an answer. The other lowers effort, which leaves Claude able to think about an occasional hard request. These questions pick between them.

**Which product runs the workload?** Managed Agents keeps thinking on at all times, so effort on the agent's model is the control to use there. Switching thinking off exists only on the Messages API, at `/v1/messages` with the `thinking` parameter, and only for select models. You set `thinking.type` to whichever value the model accepts.

**Will the code move between models?** If so, choose low effort. A request that turns thinking off fails once it reaches a model that always thinks, for example Claude Sonnet 5.6. Low effort runs on both kinds of model.

**Does the task depend on tools?** Models running without thinking, such as Claude Haiku 5.5 with `disabled`, can omit a tool call they need, or can write the call out as plain text. Weigh that risk before removing thinking from a tool-driven task.

**What effort level does the conversation need?** Several models permit thinking off only when effort is `high` or lower, and on those models effort can't change partway through a conversation. Claude Opus 5, Claude Haiku 5.5 and Claude Sonnet 5.5 carry the `high` ceiling.

**When does thinking off win?** Two cases justify it: you have measured a short task and found it too slow even at `low` effort, or you are running code built and tested without thinking and haven't yet retested it.